After restructuring its prompts, a customs-paperwork service wants evidence that its Claude Managed Agents sessions now reuse cached input. The developer has been comparing weekly totals, which mix too many shipments together.

A finer view comes from the `span.model_request_end` event. Its `model_usage` object serves cost tracking and efficiency analysis, and it holds four token counts:

```json
"model_usage": {
  "cache_creation_input_tokens": 0,
  "cache_read_input_tokens": 6656,
  "input_tokens": 3571,
  "output_tokens": 727
}
```

In this example, the request read 6656 tokens from cache, wrote none to it, used 3571 `input_tokens` and produced 727 `output_tokens`. Recording all four values for each request lets the developer compare cache reads before and after the prompt change. Turning those counts into money needs care: the price of a cache read differs by model, so no single rate holds for every agent the service runs.